Zoom Scribe offers two processing modes, fast mode and batch mode, according to the Scribe skill in the partner-built Zoom plugin (anthropics/knowledge-work-plugins). Fast mode sends a request to `POST /transcribe` and gets back immediate synchronous JSON; it is best for one short file and an interactive user experience. Batch mode submits work to `POST /jobs`, after which the caller checks status or receives a webhook. Its results are asynchronous, and it is best for archives, long media and many files.